A purchasing manager at a fastener maker often learns late that a defect investigation has turned toward bar stock bought from a vendor. He wants that finding to lead to action on the buying side.

The root-cause-capa skill in Anthropic's Claude for Manufacturing plugin has a step for this. Where the leading candidate cause points at purchased material, the skill raises the supplier-caused flag, which starts a sourcing action. Its quick start puts the step this way: "Material implicated? Raise the supplier-caused flag for Chain 5."

The condition concerns the leading candidate among the ranked causal chains that the skill produces. That candidate remains a candidate, shown with its evidence for and against, because the skill never produces a single unqualified verdict. The supplier and purchase order for the material lot are read from the ERP, either Oracle NetSuite or Infor M3.